Mei maintains the billing service inside a large repository shared by many teams. Her migration checklist makes sense only for billing, and she'd rather keep it beside that code than at the top of the repository.

Claude Code supports this with a nested skill. A skill is a folder with a `SKILL.md` instruction file, and a nested one is stored at `<subdir>/.claude/skills/<skill-name>/SKILL.md`:

```text
services/billing/.claude/skills/migrate-db/SKILL.md
```

Sessions started in `services/billing/` or anywhere below it load the skill. A session started higher up, such as at the repository root, can load it later, once Claude works on files in that subdirectory. That later loading doesn't happen while the Claude Code sandbox is on, or until a restart after turning it off. For a project's cloud threads, Mei should check which threads load the skill.